**`mcp_tool` hooks in SSH sessions**

An `mcp_tool` hook that calls a `managedMcpServers` server on the person's computer is skipped in SSH sessions, a change that Claude Desktop v6.6395.0 (2026-11-17) made for third-party deployments. The action then gets only the usual permission check. To keep the hook, set the tool's exact name to `allow` in the server's `toolPolicy`. That has a side effect: Cowork and Chat stop asking for that tool.